A sales director wants his reps to ask Claude in claude.ai about deal discussions held in Slack. He asks Ruth, an Owner of the company's Claude organization, to "switch it on for everyone" and expects that to finish the job.

The feature is the Slack connector, which lets Claude in claude.ai search channels, direct messages, and files. Turning it on has two stages. Ruth handles the first, once: she goes to **Organization settings > Connectors** in claude.ai (claude.ai/admin-settings/connectors) and enables the Slack connector for the organization. The second stage belongs to the reps, because each member connects their own account at **Customize > Connectors**.

The company must be on a Team or Enterprise plan, and the Claude app in Slack must be installed before Ruth enables the connector.